In its Enterprise AI Transformation Guide for Life Sciences, Anthropic names three strong first projects for an AI pilot. The first is scientific documentation and regulatory report generation. The second is research synthesis and literature review. The third is clinical trial protocol analysis. The guide offers them as examples of the lower-risk, high-value applications it advises organizations to start with.